Someone who wants X (Twitter) posts, replies or a content calendar in keeping with a community's trends and tone can find a plugin for that job in the Claude marketplace. It scrapes X for insights, analyzes those trends and that tone, and then generates matching content. Apify powers it, and the name it is listed under is X Content Intelligence.